A developer moving TypeScript code from an older Claude model to a newer one may find a token budget in the request, in the shape `thinking: {type: "enabled", budget_tokens: N}`. That shape belongs to older models. For Opus 4.6 and later, Sonnet 4.6 and later, and Fable and Mythos 5/5.1/5.2, the Claude API setting to use is `thinking: {type: "adaptive"}`.

```typescript
import Anthropic from "@anthropic-ai/sdk";

const client = new Anthropic();

const stream = client.messages.stream({
  model: "claude-opus-5-6",
  max_tokens: 64000,
  thinking: { type: "adaptive" },
  messages: [{ role: "user", content: "Compare two sorting algorithms" }],
});
```